A community organizer keeps forgetting to nudge volunteers about meetings and thinks an automatic reminder in their messaging app would help. Before trying a tool that builds software from typed descriptions, he wants to know what kinds of things people have actually made with one.

Anthropic's case study of Lazy AI lists examples. Lazy AI is a Claude-powered platform where users build web applications through conversational prompts, and the applications created on it included WhatsApp reminder bots, AI image generators and custom search engines. The case study presents this range as a result of making web development available to more people. The first example, a WhatsApp reminder bot, is close to what the organizer has in mind. The other two show the spread of projects, from generating images to searching.